Getting money back when a ticket becomes cheaper after purchase is one of the things promised in a plugin listing on the Claude marketplace at claude.com. The claim is that users can be refunded if the ticket price drops, even after they have booked. It comes from the listing for GoVola, a plugin for finding flight offers that can be added to Claude.